**Why a Kotlin MCP client cannot reach some servers**

A Model Context Protocol (MCP) server that accepts nothing but protocol version 2026-07-28 is out of reach for the Kotlin client built in MCP's "Build an MCP client" tutorial. Servers that accept the earlier revision connect normally. The limit comes from the MCP Kotlin SDK, whose latest stable release supports that earlier revision. Before pointing the Kotlin client at a server, check that the server accepts the version the client uses: 2025-11-25.